For a long time, a small script at a robotics lab has pulled the usage report from the legacy Usage and Cost API. Now the lab's engineers are launching literature-review agents on Claude Managed Agents (beta), some from the Claude Console and some with their own keys, and the lab manager wants to know whose runs account for what.

The script can stay, because Managed Agents session usage appears in that legacy report too. Grouping the report by `account_id` or `service_account_id` shows which account the usage is reported under.

Here `account_id` is the right field. It holds the ID of the member who started the session, and it covers sessions started in the Console or with a personal key scoped to a single workspace. Sessions started with a workspace key or by a deployment are reported under `service_account_id` instead.